A business journalist is writing about whether AI merely speeds up existing programming work or leads people to take on new work, and he needs a figure he can attribute. Anthropic's 2026 Agentic Coding Trends Report supplies one from the company's internal research: about 27% of AI-assisted work consisted of tasks that wouldn't have been done otherwise. The report lists three kinds. One is scaling projects. Another is building nice-to-have tools like interactive dashboards. The third is exploratory work that wouldn't be cost-effective if done manually. The figure appears in the report's argument that AI raises productivity mainly through greater output volume. In his article, the journalist should keep the word "about" and credit the number to Anthropic's internal research.